An event-catering marketplace added a review site to the list of places its menu assistant may search. Since that deploy, each call to the Claude API has failed with a `400` that mentions the new site by name. The entry is spelled correctly and has no scheme or wildcard.

The conflict lies outside the code. Domain restrictions for Claude's web tools exist at two levels: the `allowed_domains` or `blocked_domains` field on the tool object in a request, and organization-level settings in the Claude Console. The two apply together, so a request cannot override the organization. When a request-level allowed list includes a domain that the organization blocks, the API rejects the request with a `400` error naming the conflicting entries.

The developer can read those names from the error and drop them from `allowed_domains`. If the site is really wanted, the organization-level restriction in the Claude Console is what has to change.